**`server_tool_results` in `web_fetch.url_sources`**

`server_tool_results` belongs to the `url_sources` object of the `web_fetch` tool config in `anthropic_beta_agent`, the data source of the Anthropic Terraform provider (public beta) that retrieves a Claude Managed Agents agent. This read-only attribute says which of the web_search and web_fetch tools' results contribute URLs that may be fetched. Left unset, it is null, which allows both tools' results.

```
tools.agent_toolset_20260401.configs.web_fetch.url_sources.server_tool_results
```